Hobbyists spend whole afternoons tracing ancestors with a genealogy assistant on Claude Opus 5.6. Its archive tools sit on a partner's remote server that is updated without notice, and the developer's workaround is to restart the chat whenever a 400 appears.

The Claude API's MCP connector, which calls tools on remote MCP servers, has a beta that pins the tool list in multi-turn code: `mcp-client-2026-09-15`. It takes the place of `mcp-client-2025-11-20` and must be on every request, not just the first. It is offered on the Claude API and Claude Models on Google Cloud (Anthropic managed).

```python
client.beta.messages.create(
    model="claude-opus-5-6", max_tokens=1024,
    betas=["mcp-client-2026-09-15"],
    mcp_servers=[{"type": "url", "url": "https://example/sse", "name": "archive"}],
    tools=[{"type": "mcp_toolset", "mcp_server_name": "archive"}],
    messages=history,
)
```

Pinning matters because Claude Opus 5.6 treats a changed server tool list as a history edit. Keep assistant messages in `history` unchanged, with their `mcp_tool_listing` blocks.